To show a sensitivity label's display name as Microsoft Purview has it, look it up by `label_id` rather than trusting the name stored in the file, because the two can disagree. The Compliance API does expose the file's own name for the label, limited to 256 characters, but only in file metadata and on files attached to chat messages; Activity Feed entries leave it out. That field is `label_name`.